# Claude Enterprise or a direct provider: what your OpenTelemetry collector gets from Office agents

Office agents, the Claude add-ins for Excel, Word, PowerPoint and Outlook, can export audit traces to an OpenTelemetry collector that your organization runs. Export works in both deployment modes, so the comparison between them comes down to how much context arrives with each trace.

**Claude.ai Enterprise (OAuth)** delivers the full audit trail. Users sign in with a Claude account, so traces include user identity, MCP server metadata and file upload records. On the root `agent.query` span, one per user turn, you get these identity attributes:

- `user.email`
- `user.account_uuid`
- `user.bucket`, a deterministic hash bucket computed as the SHA-256 of the email, mod 30
- `organization.id`
- `org.rate_limit_tier`, the Claude subscription tier
- `org.type`, the Claude organization type

**Direct provider** deployments authenticate against Amazon Bedrock, Google Vertex AI or a gateway instead of Claude.ai. They deliver the core audit trail: prompts, tool inputs and outputs, and document URLs. That core payload is identical to what Enterprise sends. Everything that depends on Claude.ai account context is missing, including all six attributes above, MCP metadata and file upload spans.

**How to decide**

- If you want to group traces by person straight from span data, Enterprise gives you `user.email` and `user.account_uuid` with no extra step.
- If you want to see which MCP servers connected or which files were attached, only Enterprise records it.
- If you run on Bedrock, Vertex AI or a gateway and mainly want prompts and tool activity, you lose nothing from the core payload. Plan for one extra step to name the user: join `session.id` and `document.url` from the spans against your own identity provider's session logs.